**Can I point Claude Desktop on Windows at a third-party ssh binary via the console?**

No. When a Windows device receives `sshClientPath`, the key that names an SSH client, from the Enterprise Admin Console, Claude Desktop lets that client make the connection only if it is Microsoft's OpenSSH. Any other client named there isn't used to connect.

The consequence is worst when `sshTransport` is set to `system-openssh`: in that case, SSH connections fail under every client other than Microsoft's OpenSSH. If Windows users can't connect after you set these two keys in the console, check which client the path names.